**Q: Our Claude activity feed shows External Storage was detached from a workspace, but everyone swears they never cleared the setting. How could that happen?**

Clearing it is only one of the causes. In the Claude Compliance API's feed (`GET /v1/compliance/activities`), `platform_workspace_external_storage_detached` records a detach caused by an update that cleared the workspace's storage, an update that changed it, or the archiving of the workspace. Check for a `platform_workspace_archived` activity to test the last possibility.

The counterpart, `platform_workspace_external_storage_attached`, records External Storage being attached to a workspace. Once the attach takes effect, the prompts and completions that Anthropic retains from that workspace go to the storage's bucket. Filtering `activity_types[]` on both storage types shows attaches and detaches together.